Error handling code for the Claude API in C# often needs separate branches for different failures, and the Anthropic C# SDK provides distinct exception types to catch. Among others, there are `Anthropic5xxException`, `AnthropicApiException` and `AnthropicRateLimitException`. The model and client namespaces do not define them. The import that error handling code needs is `Anthropic.Exceptions`.

```csharp
using Anthropic.Exceptions;

try { /* Claude API call */ }
catch (AnthropicRateLimitException) { /* first branch */ }
catch (Anthropic5xxException) { /* second branch */ }
catch (AnthropicApiException) { /* third branch */ }
```